**Getting a Claude design to someone outside your company**

A customer may have no Claude account, and your organization may not permit external sharing of decks and designs. Either situation blocks a direct invitation, because outside sharing is governed by organization settings and email invitees must have their own Claude account. One route suits every recipient: turn the one-pager into a file and send it as an ordinary email attachment, using Claude's export to PDF.